**Educational prompt in a video script routing workflow**

The Educational prompt is one of the specialized prompts in an example routing workflow, a pattern in which a topic is categorized first and then sent to Claude with instructions suited to its category. It might read:

```
Develop a clear, engaging script about [TOPIC] that transforms complex information into digestible insights using relatable examples and thought-provoking questions.
```

`[TOPIC]` is the placeholder for the user's subject. The prompt applies to topics that were classified as Educational.